A minimal base image can look complete and still lack what a self-hosted Claude Managed Agents SDK worker depends on. Archive extraction is where the languages differ: Python and Go handle it with their standard libraries, while TypeScript relies on `unzip` and `tar` found through `PATH` and also needs Node.js 22 or newer. The shell is located differently, because `PATH` plays no part in finding it. An image with bash only at `/usr/local/bin/bash` does not qualify, since the SDK helpers require `/bin/bash`.